**`examples/run1-webshop` in anthropics/oncall-kit**

The `examples/run1-webshop` directory of the GitHub repository anthropics/oncall-kit contains a complete setup run for a channel named `#checkout-oncall` at an invented web shop. Everything in it is fictional, and its files are the artifacts that the setup phases produced, `STACK.md` among them. The on-call it depicts handles payments and checkout, and it is deliberately not a CI on-call. That choice is meant to show that the kit discovers a team's own failure classes rather than assuming the ones CI would have.